**Replacing assumptions with observation in Agent Skill authoring**

Improving an Agent Skill from what really happens, instead of from guesses, takes three inputs. Knowledge of the domain comes from the developer. Insight into an agent's needs comes from the Claude instance that helps write the Skill's `SKILL.md` instructions. Evidence of gaps comes from a second Claude instance using the Skill on real work. Combining them over repeated rounds is iterative Skill development, with the author labeled Claude A and the tester Claude B.